A small change to a feature or spec can produce drastically different code, and an agent can find it harder to undo changes it has already made. For those reasons, learning a requirement midway through implementation can be relatively costly. Requirements that a person recognizes only on sight are what the author of "A field guide to Claude Fable 5" (July 6, 2026) calls unknown knowns. Where there are many of them, the author's recommendation is to bring them out early by asking Claude to brainstorm and prototype together with the user.